**I hit my usage limit while using Claude Code inside my editor. Is there a quick way to get more from there? I'm on Max.**

Look at the usage-limit banner. Claude Code 2.1.301 (October 15, 2026) added a "Get more usage" link to that banner in the VS Code and JetBrains panels.

The link was added for Pro and Max plans, so your Max plan qualifies. If you are in one of those two panels and the banner shows no such link, confirm that your Claude Code version is 2.1.301 or later.